A developer tuning a podcast summarizer on the Claude API quits whenever two prompt edits in a row fail to help. He suspects that he gives up early, and he would like a rule that also stops him when speed gets worse.

The "until plateau" option in the `/claude-api hillclimb` workflow supplies that rule for its loop of changing the app and rerunning a fixed eval. The loop ends on either of two conditions. First, the target metric improves by less than a threshold, delta, for K consecutive rounds. Second, a guardrail metric regresses outside noise. Guardrails are the other recorded metrics, which must not get worse beyond the eval's run-to-run variation.

K should be at least 3, because two flat rounds is too few to call a plateau. He sets K to 3 with summary quality as the target, leaving latency as a guardrail.